Service Accounts is a group of five endpoints in the Claude API's beta organization API for managing service accounts as members of a workspace. The operations are named List Service Account Workspace Members, and Create, Get, Update and Delete Service Account Workspace Member. Every one of them sits under the same base path, where `{workspace_id}` identifies the workspace:

```
/v1/organizations/workspaces/{workspace_id}/service_accounts
```

List and Create use this path as written, while Get, Update and Delete append `/{service_account_id}` to address one service account.